A real estate agent has gathered names in GoHighLevel for years, and the list has grown messy. Some people appear twice, many records are half empty, and the tags are inconsistent. He would like to sort it out by typing requests in a chat.

Contact Manager for GoHighLevel, a Claude marketplace plugin made by MakeBox AI, is built for this purpose: keeping GoHighLevel contacts clean and easy to use from the chat. It finds people and segments, meaning groups of contacts that match some criteria. It shows one full contact card, spots duplicates and empty fields, adds new contacts, and changes tags or fields for many people. The agent could start by asking which records are duplicated, continue with the ones that have gaps, and finish by fixing tags across the list.